"If we host the sandboxes ourselves, does the conversation vanish when the work is done?" asks a developer of a garden-design app. She has assumed that finished Claude Managed Agents (beta) sessions clean up after themselves, so her code has no deletion step.

That assumption doesn't hold. A session is a stateful resource, and its transcript persists until you delete it. If the app is meant to drop old design conversations, its own code has to delete them.

Zero Data Retention (ZDR) doesn't generally change the picture, because Managed Agents is not eligible for ZDR. There is a single exception: self-hosted Managed Agents under Legacy ZDR. Self-hosting alone isn't enough for that exception, since it applies only under Legacy ZDR.